**The transport provider's view of an MCP tunnel**

Cloudflare is the transport provider for MCP tunnels on Claude Platform and a subprocessor for the research preview. It cannot read Model Context Protocol (MCP) request or response payloads. It does receive four kinds of connection metadata:

- the egress IP address of the host that runs cloudflared, the tunnel connector
- a cloudflared host fingerprint
- connection timing and byte-volume
- the `*.tunnel.anthropic.com` subdomain assigned to the tunnel

Anthropic's agreement with Cloudflare restricts its use of this telemetry.